A mobile-game studio plans a "Pause project" toggle for shelved prototypes. Switching it on would lock the design agent's accumulated notes, and switching it off months later would let work resume.

ArchiveMemoryStore in Claude Managed Agents (beta) does not suit a toggle. A memory store is the persistent container for an agent's notes, and archiving one is permanent because there is no unarchive operation:

```
POST /v1/memory_stores/{memory_store_id}/archive
anthropic-beta: agent-memory-2026-07-22
```

From then on the store rejects writes and can't be attached to new sessions. Three things remain possible through the API: reading, deleting and redaction. A cancelled prototype is therefore a sound candidate for archiving, as the studio can still read its level ideas afterward. A prototype that might come back should stay unarchived, with the paused state tracked in the studio's own application.